Distractors, the incorrect options in a math item, are built from research-grounded student errors in the k12-check-for-understanding skill (anthropics/k12-teacher-skills). A vague next step like "revisit prior-grade content" is likewise replaced by a named sub-skill or task type, taken from instructional guidance. Both the errors and the guidance come back from a single Learning Commons Knowledge Graph call on the resolved standard:

```
find_misconceptions_for_standard(caseIdentifierUUID, subject="Mathematics")
```